How much of a birdwatching field-notes app has to change when the Claude client swaps its networking library? The developer fears a long audit. Her whole setup gives the client a number of seconds to wait and a retry count:

```python
from anthropic import Anthropic

client = Anthropic(timeout=30.0, max_retries=3)
```

This code needs no edit. The `anthropic` Python SDK 1.x uses `httpx2`, the API-compatible, maintained fork of `httpx`, with the same classes and the same behaviour. The switch matters only for `httpx` objects that cross the SDK boundary, either handed to the SDK or received from it. Plain values such as `timeout=30.0` and `max_retries=3` are not such objects.

Her audit shrinks to a search for `import httpx` and `from httpx`. A hit needs attention only where an object like `httpx.Timeout` goes into the SDK or a response object comes out of it.